**I kick off long jobs in Claude Code and walk away, then come back to find everything stuck on a permission prompt. Can it just say no and keep going?**

Yes. Claude Code 2.1.319 (November 6, 2026) added the `permissions.denyInsteadOfPrompting` setting for this case. With it, a tool call that would otherwise wait on a permission prompt is denied, and the turn continues. Note that the call is refused rather than approved, so the action that needed your permission doesn't run. The setting applies in terminal sessions, subagents and teammates, so a subagent's tool call is denied in the same way as one in your terminal session.